Seat availability for a regional ferry line lives inside the company's own booking application. The developer building a trip-planning agent needs it to ask "how many seats are left on this sailing?" and have that application reply.

Custom tools in Claude Managed Agents exist for this case, where the developer's own app must answer the tool calls. A custom tool is defined by three things:

- a name, such as one for checking seats
- a description of what the tool does
- an input schema, here covering the sailing and the date

The handler, meaning the code that looks up the seats and produces the answer, belongs to the ferry company's app. Custom tools are not the route for everything else. File and shell work is covered by the prebuilt `agent_toolset_20260401`, and third-party services such as GitHub, Linear or Slack connect through MCP servers.